# How your worker setup changes what a pause can end

Teams that run self-hosted Claude Managed Agents should know, before an emergency, how their workers behave when an agent is paused. A pause interrupts the agent's running sessions, but how quickly commands and processes end depends partly on what executes them.

**Which image runs the commands?** The sandbox images shipped with the release usually end a running command at once, or within about 30 seconds if the worker still responds. Other workers make no such promise and can run the command to completion.

**Is anything queued?** This risk applies to every kind of worker. As long as the agent's status is `pausing`, any worker can start a queued command or file write, including one that the session history already marks as interrupted.

**Does the worker live in a container or pod?** Background processes continue until the session's container or pod ends. When a worker runs outside a container or pod, those processes can keep going even after the worker itself has ended.

**What traffic is in flight?** Git transfers that pass through the server end within about 10 seconds. The egress gateway takes longer: it can send credentials for 1 minute and hold connections for 2 minutes.

Whatever the answers, the operator's response is to stop the sandbox. That is the remedy for lingering background processes, and it cuts Git and gateway traffic sooner than the delays above. For running and queued commands and for file writes, add one more task afterward: check whether the last tool calls took effect.